# Design Note: Equipping an Agent and Checking Its Work

**Context.** A support team intends to add an AI agent that drafts help articles. This note applies guidance from Claude Academy's course "Building Effective Human-Agent Teams," which lists four principles of healthy human-agent teams: the right information access, gradual release, clear roles, and a written north star (a clear goal for the team). Two decisions from the course's readiness checklist are recorded here, both to be settled before the agent joins the work.

**Decision 1: Give the agent the tools its job requires.** The course treats an agent as a teammate when it asks whether every teammate has the tools for the job. The team will therefore list what drafting an article requires and confirm that the agent has access to each item, just as it would for a person in that role.

*Rationale:* An agent that lacks access does thin work, guesses, or makes mistakes.

**Decision 2: Check key work before a person sees it.** The course names three forms such a check can take:

- A rubric
- A test
- A second agent that reviews the work

For article drafts, the team will use a rubric. The check comes ahead of the human editor, so a draft is measured against the rubric first and reaches a person afterward. The guidance concerns an agent's key work, which in this case is the draft itself.

*Rationale:* A check placed before human review cuts the time it takes to finalize an agent's work.